Hoping that zero means "unlimited", a developer at a mining company set the tool output cap to `0` and got 400 Bad Request. He had been trying to recover long tool output that his archive of cloud Claude sessions was cutting short.

The Compliance API's remote session messages endpoint (Claude Enterprise only) has two caps: `tool_use_input_max_bytes` for tool call inputs and `tool_result_max_bytes` for tool results. Each defaults to 10,000 bytes, and any block that a cap shortens is marked `"truncated": true`. A value of `0` is rejected. The value that asks for the most is `-1`, which selects the server maximum of about 1 MiB for each string:

```bash
curl --fail-with-body -sS -G \
  "https://api.anthropic.com/v1/compliance/apps/sessions/remote/cse_01WpQrStUvXyZaBcDeFgHjK6/messages" \
  -H "x-api-key: $ANTHROPIC_COMPLIANCE_ACCESS_KEY" \
  -H "anthropic-version: 2026-10-21" \
  --data-urlencode "tool_use_input_max_bytes=-1" \
  --data-urlencode "tool_result_max_bytes=-1"
```

Because `-1` is still a maximum, his code should keep checking the `truncated` flag.